A lead engineer reviewing a junior colleague's design study wants a plain record of which requested values actually changed the part and which did nothing.

In Anthropic's Claude for Manufacturing plugin, the design-space-explore skill keeps that record on a block named `parametric_check`. Before generating variants, the skill has Claude test each parameter that the engineer named to see whether it is driving, meaning that changing it regenerates the geometry that depends on it. Each result goes under one of two names. `driving_parameters` holds the parameters confirmed to drive geometry. `requested_not_driving` holds the ones that the engineer asked for but that are not actually driving.

If `wall_thickness` and `rib_count` both regenerate the part while `hole_spacing` leaves the holes in place, the first two are recorded as `driving_parameters` and the third as `requested_not_driving`.